According to the `tres-upload-tx-header-validation` skill in the TRES Finance plugin for Claude Code, TRES validates the header row of a bulk transaction upload CSV against human-readable display names, written with spaces and title case. It does not accept snake_case keys (lowercase words joined by underscores). With the wrong names, the upload fails with this error:

```
Missing required column(s): Year, Month, Day, Time, Organizational Wallet, Participating Wallet, Network, Direction, Financial Action, Asset Identifier, Amount, Fiat Currency, Transaction Hash, Transfer ID, Function Name, Method ID
```